**The Endor Labs Agent Kit and endorctl**

The Endor Labs Agent Kit plugin for Claude Code automates three tasks for endorctl, which is the Endor Labs command-line interface (CLI): installation, authentication, and configuration. Its marketplace listing presents this automation as what lets developers scan, prioritize, and fix security risks in their software supply chain while staying in their coding environment. The plugin is also described as Endor Labs AI Plugins.